**Our plugin system inserts new tools at the top of the array mid-chat, and the cache dies. Is there a better pattern?**

There is. When adding a tool partway through a Claude API conversation breaks the prompt cache, the likely cause is what you describe: the tool was prepended to the tools array.

Don't add tools to the array later. Declare each plugin tool from the very first request with `defer_loading: true`, and let tool search load it inline when it's needed.

Two limits apply when you set this up. At least one tool must remain without `defer_loading: true`, or the request fails with `At least one tool must have defer_loading=false`. The tool search tool itself must never be deferred.